**Mobile app restriction in Claude organizations**

Claude has an organization-level setting that governs one route into an organization: the Claude mobile apps. Owners on Team and Enterprise plans control it through the Mobile app restriction menu in Organization settings. With it, an owner decides whether members can reach the organization from those apps, and can either restrict that access or block it.

The menu holds three values. No restriction places no limit on access from the mobile apps. Block all mobile apps closes that route. Between them sits Block unmanaged apps, under which a single app is allowed: Claude for Intune. That app is for iOS, and the allowance applies on Enterprise plans that have set it up. The middle value therefore depends on three conditions together, namely the iOS platform, the Enterprise plan and a completed Claude for Intune setup.

The scope of the setting is limited to the mobile apps. Claude on the web is unaffected, and this remains true when the web version is opened in a phone's browser. Claude Desktop is also outside the setting's reach. An owner should note one further limit, which is that push notifications may still arrive. A restriction chosen in this menu is a rule about the Claude mobile apps rather than about phones as devices.